**I've used AI for lesson drafts for a while, and the first output is rarely right for my students. Does the Claude Academy educator course teach a method for fixing that?**

It does. "AI Fluency for educators" teaches participants to use the Description-Discernment loop to evaluate and refine AI-generated materials. The loop takes its name from two of the 4Ds in the AI Fluency Framework, Description and Discernment (the other two are Delegation and Diligence). The standard you measure against is your students' needs. A draft lesson gets evaluated for how well it serves the students you teach and is then refined accordingly. Using this loop is one of the listed outcomes of the course.